"Out of budget" and "above your cost limit" look alike but point to different amounts of money in a measured latency search on a Claude API workload. Both are reasons for the status "not tried" in the options table. "Out of budget" refers to the budget for measuring, agreed in dollars and time. "Above your cost limit" refers to the cost limit per task. The two are separate decisions that go with the plan, and a budget for measuring is not a cost limit per task.